The `--resume` picker, the list from which a Claude Code user chooses a session to resume, was narrowed in version 2.1.90 on April 1, 2026. After that change it no longer showed two kinds of sessions: those created by `claude -p` and those created by SDK invocations.